**We still have some work running on Claude Sonnet 4.6. Will skills that an MCP server provides load there, or are certain models left out?**

They won't work on Claude Sonnet 4.6. Skills over MCP, the beta feature announced on November 24, 2026 that lets MCP servers deliver skills alongside their tools, doesn't work with Claude Opus 4.7, Claude Sonnet 4.6, or older models. Anthropic also states a limit by session type: the feature doesn't work in HIPAA sessions.